**Can my Claude Code launcher script inject an extra flag or tidy up the arguments before it hands off?**

No. A launcher set with `CLAUDE_CODE_PROCESS_WRAPPER` (v2.1.208 or later, ignored on Windows) must not reorder, absorb, or add to Claude Code's arguments. It removes only its own arguments, which arrive first, and passes the rest to `exec` as they came. This script handles the value `/opt/corp/launcher --profile cc`:

```bash
#!/bin/sh
if [ "$1" = "--profile" ]; then
  profile="$2"
  shift 2
fi
exec "$@"
```

Avoid relying on how Claude Code's arguments are spelled as well. A flag's value may come as a separate argument, `--flag value`, or joined, `--flag=value`, and the form a given flag uses can change between versions.